Every month, Wei copies cost figures from dashboard charts into a spreadsheet so accounting can see what each employee used. He is an Owner on a Claude Team plan.

The spend report export in Claude usage analytics for Team and Enterprise plans replaces the copying. It produces a CSV file with per-user, per-model token usage and estimated spend for a chosen period. The steps are:

1. In Analytics, scroll to the "How much is Claude costing?" section.
2. Click "Export spend report".
3. Select MTD, Last Month, Last 90 Days or Custom.
4. For Custom, choose start and end dates.
5. Click "Download".

A Custom range can go back up to 90 days, and the most recent data available is from yesterday. Enterprise Admins cannot view Spend, and seat-based Enterprise plans show spend reports only with usage credits enabled, covering overage spend only.